A food delivery marketplace sorts a constant stream of customer messages and answers many of them in live chat. Replies have to feel immediate, the volume is large, the budget is tight, and the messages about tangled refunds still call for careful reasoning.

Claude Haiku 4.5 was positioned for this mix of needs. Anthropic launched it on October 15, 2025 as its fastest and most intelligent Haiku model at that time, with near-frontier performance. Three kinds of work were named as ideal for Claude Haiku 4.5: real-time applications, high-volume processing, and cost-sensitive deployments that require strong reasoning. The live chat is the real-time case, the message sorting is the high-volume case, and the refund handling on a limited budget is the third. The "fastest and most intelligent" description compares it with Haiku models as of its launch date.